A student contributor fixed a bug in the Anthropic SDK for PHP and asks a mentor what a reviewer might still object to. The mentor points to three rules in REVIEW.md of anthropics/anthropic-sdk-php, each reported as Important.

If the logic she repaired exists more than once, fixing only one copy is flagged, so she should search for the other copies and fix them too. If her change alters behavior, it needs a test that fails before the change and passes after it; a behavior change without one is flagged. And if she wrote out by hand a list of fields, variants or names that generated code also carries, and a missed member would cause a bug, the list needs a tripwire test, one that catches the missing member. A list of that kind with no tripwire test is flagged.